**Q: In claude-quickstarts `openshell-policy/`, when does a session lose its `/workspace`, and when is the sandbox kept but the session refused?**

Replacement happens when a reused or stopped sandbox no longer proves inside the ceiling (the signed policy boundary), or a stop locked it down. The log shows `cannot be used as it is`, then `replacing ..., /workspace included`, and the new sandbox starts with a freshly proved policy and an empty `/workspace`. When `verify-sandbox` gets no verdict, it keeps the sandbox and runs nothing. `error` or `inconclusive` means `openshell-prover` is missing from PATH or timed out. `unsupported` means the sandbox holds an unprovable rule, most often one approved by hand; remove it with `openshell policy update`, or delete the sandbox and lose its `/workspace`. Then `agentpolicy resume --session sesn_...` lets the next message run.